**Q: How do I provoke a schema enforcement failure on demand with Claude structured outputs? I need a request recipe for CI.**

Send a short prompt to the Claude API with this raw JSON schema as the output format:

```json
{"type": "object", "properties": {"next": {"$ref": "#"}}, "required": ["next"], "additionalProperties": false}
```

Every object requires a `next` property that points back to the root. Two conditions apply. First, pick a model that returns `stop_reason: "schema_enforcement_failed"`, the signal for output that doesn't match its schema; it exists on models later than Claude 5.5. Second, set `max_tokens` to 1,024 or more (`maxTokens` in Java and PHP, `MaxTokens` in C# and Go), because a lower limit can end the request first. Keep the schema inside your test code: recursive schemas aren't supported, even though the API accepts this particular one.